Suppose an eval runner for a Claude API app grades one response, then calls the model again to obtain a transcript for the results file. The developer who later reads that transcript is looking at a different sample from the one that earned the score. To prevent this mismatch, `/claude-api hillclimb` (the loop of running an eval, reading failures and changing the app) requires one model call per case to supply both the transcript and the score.